**Should every improved score be green on my hillclimb page?**

*I've got a custom results page for my Claude Platform eval hillclimb and I was going to colour every increase green and every drop red. Any reason to hold back?*

Yes: colour or bold only the changes that clear noise. A small movement between variants that falls inside the noise gets no such emphasis. State the uncertainty in plain words as well, by putting either the interval or the phrase "within noise" right beside the score it qualifies. With that in place, someone scanning the page finds emphasis only on differences larger than the noise, and can read next to each score how far to trust it.